**Q: I've worked with Agility CMS for years and want exact names. What does the MCP server call its tools for content items, pages and approvals?**

The content and page tools named in the Agility CMS listing in the Claude marketplace include `get_content_item`, `get_content_items`, `delete_content_item`, `delete_page`, `reorder_page_modules`, `manage_content_workflow` and `manage_page_workflow`. Workflow is split into two tools, one named for content and one for pages, and the listing says the Agility CMS MCP server can move items and pages through approval. Destructive actions are gated: deletes require typing `DELETE`, and publish and unpublish ask for explicit confirmation.